`/rename` and `Ctrl+R` set the name of a Claude Code background session, which is a conversation listed in the research-preview agent view. From v2.1.202, a name set either way persisted when the supervisor, the manager of background session processes, stopped and restarted the session's process. In earlier versions the session reverted to the name that it was dispatched with.